An auction house turns consignors' emailed descriptions into catalogue lots. One engineer describes a lot with a Pydantic class, another keeps a JSON schema dictionary shared with the web team, and nobody is sure where each one goes.

Structured output, meaning a reply shaped to a schema, takes two forms in the `anthropic` Python SDK 1.x. A raw schema dict belongs under the `"format"` key of `output_config`. A type, such as a Pydantic model, is passed as `output_format` to the `parse()`, `stream()` or `tool_runner()` helpers, or to the non-beta `messages.count_tokens()`. Those helpers take no other kind of `output_format` value.

```python
from pydantic import BaseModel

class Lot(BaseModel):
    title: str
    estimate: int

# Type form
client.beta.messages.parse(..., output_format=Lot)

# Dict form
client.beta.messages.create(
    ...,
    output_config={"format": {"type": "json_schema", "schema": Lot.model_json_schema()}},
)
```

When a class already exists, the `parse()` form is usually the better choice.